**Which signer identity and issuer should cosign expect for MCP tunnel releases? I'm hardcoding them in CI.**

For Claude Enterprise MCP tunnel releases, use cosign 3 or later with these two flags:

```bash
--certificate-identity-regexp '^https://github\.com/anthropics/(mcp-gateway|tunnel)/\.github/workflows/publish\.yml@refs/heads/main$' \
--certificate-oidc-issuer https://token.actions.githubusercontent.com
```

The regular expression matches the `publish.yml` workflow on the `main` branch of either `anthropics/mcp-gateway` or `anthropics/tunnel`. Pass both flags to `cosign verify` and to `cosign verify-attestation`.

Since you're hardcoding the values, know that the signing identity may change. If it does, the MCP tunnel releases page gives the new value for `--certificate-identity-regexp`, so update your CI from there. That page is also where the chart version and digests come from.